Getting a security finding to the patching stage with its full history intact is the aim of a workflow that Anthropic describes under the heading "Secure source code, end to end." In that workflow, context is carried from stage to stage as the work moves through threat modeling, discovery, verification, triage, and finally patching, all run on a team's codebase as a single continuous loop. Anthropic's cybersecurity solutions page names Claude as the system that runs this loop.